For an agent to work on a GitHub repository or a set of files in Claude Managed Agents, those items are attached to the container at startup. A memory store reaches the container the same way, and it must be planned for in advance, because adding it afterwards through `resources.add()` is not supported. All three go into the optional `resources` array of the session creation request.